The owner of an email-campaign tool asks for a dashboard showing how much each generated draft consumed and why generation ended. Drafts are streamed from Claude in Java, and the current code appends text pieces to a `StringBuilder`, which holds words and nothing else.

`MessageAccumulator` in the Anthropic Java SDK supplies the missing data. It takes the stream's events and builds the final `Message`, including content, tool calls, stop reason and usage. Joining the deltas (the incremental fragments) by hand is the approach to avoid.

```java
MessageAccumulator accumulator = MessageAccumulator.create();
try (StreamResponse<RawMessageStreamEvent> streamResponse = client.messages().createStreaming(params)) {
    streamResponse.stream().forEach(accumulator::accumulate);
}
Message message = accumulator.message();
```

The dashboard reads its figures from `message`, for instance the stop reason through `stopReason()`. `accumulator.message()` throws unless the stream was read to its end. Requests made with `client.beta().messages()` use `BetaMessageAccumulator` instead.